The container filesystem is the handoff channel between specialists in a Claude Managed Agents (beta) multiagent pipeline. Every thread (the context-isolated event stream in which one agent runs) reads and writes the same files, but no thread sees another's conversation. A file that one specialist writes can therefore be opened by the next, provided the next one is told where it is. For that reason, the lead (the coordinating agent) names both the input paths and the output paths in every task it delegates.